Some captions from a garden-center product catalog tool name the wrong plant. To investigate, the developer has been printing prompts to a separate log file and matching them by hand against her Claude traces, which contain no text.

The traces lack text because the Anthropic SDK's OpenTelemetry option `traces.content_mode` defaults to `metadata_only`. Switching it to `content` puts prompts and responses into the spans, the SDK's trace records, so the side log can go.

She can set `ANTHROPIC_OPEN_TELEMETRY_TRACES_CONTENT_MODE=content` or configure it in Python:

```python
client = Anthropic(open_telemetry={"traces": {"content_mode": "content"}})
```

Other SDKs spell it `traces.contentMode` (TypeScript, Java, PHP), `Traces.ContentMode` (C#), `option.WithOpenTelemetryTracesContentMode()` (Go) and `Traces::content_mode()` (Rust). If her client already receives `open_telemetry` in code, the environment variable is overridden, so the setting belongs in code.